**The `/redact` endpoint for Managed Agents memory versions**

`/redact` is the path suffix of RedactMemoryVersion, a memory store operation in the Claude Managed Agents beta. It targets a memory version, meaning a historical snapshot of a memory taken when that memory was changed. The call takes the text out of the snapshot but preserves its actor (who made the change) and its timestamps (when it happened).

```http
POST /v1/memory_stores/{memory_store_id}/memory_versions/{version_id}/redact
x-api-key: <key>
anthropic-version: 2026-10-21
anthropic-beta: agent-memory-2026-07-22
```

Memory store requests take `agent-memory-2026-07-22` as their beta header; adding `managed-agents-2026-04-01` to the same request returns a 400.